**Actions no permission mode auto-approves (TypeScript Agent SDK)**

There is a set of actions that none of the permission modes in the TypeScript Agent SDK approves automatically. The modes are `default`, `acceptEdits`, `bypassPermissions`, `plan`, `dontAsk` and `auto`. Writing a rule that matches one of these actions is not a way to get it cleared in advance, because such actions fall outside what an allow rule can pre-approve.